**Am I right that the ngrok plugin for Claude has "get" tools for a connection and for a traffic inspector request?**

Correct. The tool list for the ngrok plugin in the Claude marketplace includes two retrieval tools that begin with `gw_get_`:

```
gw_get_connection
gw_get_traffic_inspector_request
```

As the names indicate, `gw_get_connection` retrieves a connection and `gw_get_traffic_inspector_request` retrieves a traffic inspector request. No other listed tool uses the `gw_get_` prefix. Three more tools have "get" in their names without that prefix: `get_resource`, `docs_get_page` and `docs_get_error`.